**Q: Mouse scRNA-seq QC. Which gene name prefixes mark mitochondrial, ribosomal and hemoglobin genes?**

For mouse (Mus musculus), the scverse QC guidelines in the single-cell-rna-qc skill of Anthropic's bio-research plugin give these patterns, where `*` stands for the rest of the gene name:

- Mitochondrial genes: `mt-*`, in lowercase, such as `mt-Nd1` and `mt-Co1`.
- Ribosomal genes: `Rpl*` and `Rps*`, with only the first letter capitalized. `Rpl` marks the large subunit and `Rps` the small subunit.
- Hemoglobin genes: `Hb*`, but not `Hbp1`.

Capitalization is what separates these from the human patterns, which are uppercase: `MT-*`, `RPL*`, `RPS*` and `HB*`.